# Code review: a script that lists work items

**Submitted code.** The script is meant to fetch all the work items in an environment from the Claude API's beta List Work Items endpoint. The team's shell profile sets `ANTHROPIC_API_KEY` to a Claude API key.

```bash
curl "https://api.anthropic.com/v1/environments/$ENVIRONMENT_ID/work?limit=5000&page=2" \
    -H 'anthropic-version: 2026-10-21' \
    -H 'anthropic-beta: managed-agents-2026-04-01' \
    -H "Authorization: Bearer $ANTHROPIC_API_KEY"
```

**Credential (blocking).** The token is the wrong kind. On `api.anthropic.com`, List Work Items rejects a Claude API key and accepts the environment key as the bearer token. The slip is easy to make, because Anthropic's curl example for this endpoint names its variable `$ANTHROPIC_API_KEY`, yet the value sent has to be the environment key. A separate variable name keeps the two keys apart.

**`limit=5000` (blocking).** This parameter caps the number of work items returned, and its range runs from 1 to 1000. Omitting it gives the default of 20. Use 1000 if the aim is the largest page.

**`page=2` (blocking).** The `page` parameter is not a page number. It takes the opaque cursor that the previous response returned in `next_page`. The first request has no earlier response, so it should omit `page`, which is optional.

**Headers (approved).** The two `anthropic-` headers are optional and carry the values used in Anthropic's examples.

**Revised first request:**

```bash
curl "https://api.anthropic.com/v1/environments/$ENVIRONMENT_ID/work?limit=1000" \
    -H 'anthropic-version: 2026-10-21' \
    -H 'anthropic-beta: managed-agents-2026-04-01' \
    -H "Authorization: Bearer $ENVIRONMENT_KEY"
```

Later requests add `page` with the `next_page` string, for as long as that field is not null.